**Do I have to know which Realize MCP tool to call before asking Claude about my campaign data?**

No. The Realize Plugin in the Claude plugin marketplace includes realize-analyst, which routes each request to the right Realize MCP tool or tools. The Realize MCP is the plugin's connection to mcp.realize.com. The realize-analyst component is meant for cases where a user asks in natural language about Realize campaigns, accounts, conversion tracking or performance data. You phrase the question in ordinary words, for example about how a campaign is performing, and realize-analyst directs it to one tool or to several, depending on the request.